**Expansion phase: training and new functions**

Expansion is the fourth and last phase of a Claude for nonprofits rollout, aimed at advanced use cases and impact. It has two recommended actions. Organizations run internal train the trainer programs to build expertise, and they identify new organizational functions interested in adopting Claude. The Claude train the trainer program, a self-paced course, is a key resource for this phase.